Gate B of the k12-check-for-understanding skill (anthropics/k12-teacher-skills, on Anthropic's GitHub) is the reverse of Gate A, the test for a single defensible answer. It asks whether the error each distractor, or intended wrong choice, is meant to reveal actually produces that choice. A distractor that no described reasoning reaches is unpickable. The student it was written for then lands on a different choice, where no row of the teacher's interpretation guide is waiting for that error.